**Q: We write to our outside firms pretty casually, first names and bullet points. I'm told oc-status will follow that rather than forcing a formal register. True?**

True, as far as the skill's instructions go. The oc-status skill in Anthropic's litigation-legal plugin (repository anthropics/claude-for-legal) tells Claude to adapt the tone of each status email to the outside counsel directive style recorded in the plugin's `CLAUDE.md`, found at `~/.claude/plugins/config/claude-for-legal/litigation-legal/CLAUDE.md`. The skill's stated reason is that legal departments differ: some shops are "dear counsel" formal, and others are first-name-and-bullets. Its instruction is to match whichever style the department uses, so your casual register needs to be what that file describes.